The labels *no prior fix on record* and *history not searchable* on the claude-for-manufacturing plugin's Quality Register page both mean that nothing is known about an earlier fix having held, and the page never treats either case as a fix that held. Which label a row gets depends on its `recurrence` value, copied unchanged from the NCR (nonconformance report). Under the quality register record contract, both labels are how the page displays a null `previous_fix_held`.